A C# service at a tabletop publisher produces enormous campaign sourcebooks through batch requests, one book per request. It sends the `output-300k-2026-03-24` beta header and a very large `MaxTokens`. After the model changed to Claude Opus 5.6, those requests returned errors.

The header provides extended batch output, and on Claude Opus 5.5 it raises the output limit for batch requests. Extended batch output isn't available on Claude Opus 5.6, where the header has no effect. The standard limit therefore applies, and a request whose output cap exceeds it returns an error. That cap is `max_tokens` in the API, spelled `MaxTokens` in C# and Go and `maxTokens` in Java and PHP. The publisher needs to keep batch output within the standard limit, for example by requesting a sourcebook in smaller parts.